Counting dimensions for a Claude Platform report means skipping the project tags. A request grouped by `claude_project_id`, `model` and two project tags uses two of the five `group_by` dimensions that the Usage and Cost Analytics API allows. Spare room doesn't make every combination valid in this beta (`analytics-usage-cost-2026-08-24`): once a project or project tag grouping is present, a `400` error comes back if the request adds an `rbac_group_ids` filter or groups by `rbac_group_id`.